Prompt caching on Claude Fable 5 is billed at three separate rates, each per million tokens (MTok). A 5-minute cache write costs $12.50 / MTok, a 1-hour cache write costs $20 / MTok, and a cache read costs $1 / MTok. The read price equals 10% of the model's $10 / MTok base input price. That percentage is not universal across Claude models: the cache read rate differs by model, and on Claude Fable 5.2, for instance, it is 2.5% of base input.